Spans in OpenTelemetry format are emitted by the Anthropic Java SDK on one condition: the application must register an OpenTelemetry tracer provider. After that registration, each request that the SDK sends to the Claude API gets its own span. The spans can be sent on to an observability platform, which involves its own OpenTelemetry setup.